**"Delete" on a Claude Enterprise group**

"Delete" is found in the menu button to the right of a group in the Claude Enterprise groups list. Deleting a group leaves the custom roles that were assigned to it unaffected and removes nobody from the organization. It does remove the group's access to any projects shared with it, so members lose those projects unless they have access another way. Groups synced from an identity provider via SCIM can't be deleted in Claude.